A tester at a home appliance maker reports a bug in the support app: when the app moves from one conversation to another, a half-typed message vanishes. Lucía, the developer, finds that her code keeps a single set of variables for all conversations.

The Contact Center iOS runbook in the partner-built Zoom plugin (anthropics/knowledge-work-plugins) addresses this under event/state handling for Zoom Contact Center. It advises tracking state by `engagementId`, the identifier of an engagement, and says not to assume a single engagement forever. It also advises keeping service/channel state isolated per active engagement, and handling context-switch events without losing draft or chat workflow state.

Lucía changes her storage so that each draft and each piece of channel state is held under its own `engagementId`. She then repeats the switch to confirm that the draft survives, and that no stale state from the other engagement appears.